**Q: I assumed the JSON schema on a Claude tool was only a description for the model to read. Can I have the output actually held to it?**

You can, through "strict" mode. In tool use on the Claude API, you define a JSON schema for each tool, and the model uses those schemas to determine when and how to call the tools. The feature also supports a "strict" mode, which makes the model's JSON output follow the JSON schema that you provide in the input parameters.

So the schema can serve two purposes: it informs the decision about using a tool, and in strict mode the JSON output conforms to it. For an application built on the Anthropic Java SDK that relies on tool JSON matching the declared schema, strict mode is the option to use.